While building an automated review step for a hiking-trail map, a developer tested everything from a pull request. After the merge, the push-triggered GitHub Actions run could no longer reach the Claude API, and the Claude Console's authentication history listed the reason `match_subject_prefix`.

The job uses Workload Identity Federation (WIF), where a federation rule decides which GitHub identity tokens may be exchanged for an Anthropic access token. That deny reason means the format of the token's `sub` (subject) claim doesn't match the rule. It is the most common cause on the GitHub Actions side, because the end of `sub` depends on the event:

- Branch push: `repo:<owner>/<repo>:ref:refs/heads/<branch>`
- Pull request: `repo:<owner>/<repo>:pull_request`
- Environment-gated deployment: `repo:<owner>/<repo>:environment:<name>`

His rule's `subject_prefix` ended in `pull_request`. To trust pushes to `main` instead, he changes it to `repo:your-org/your-repo:ref:refs/heads/main`.